**Q: Where do I put the "why this is good" note for an example in a Claude prompt, and what might it say?**

One pattern is to place the example output inside `<ideal_output></ideal_output>` tags and write the explanation right after the closing tag. For a prompt that produces meal plans for athletes, it looks like this:

```
<ideal_output>
[Your example output here]
</ideal_output>

This example is well-structured, provides detailed information 
on food choices and quantities, and aligns with the athlete's 
goals and restrictions.
```

The tagged block holds the response you want Claude to learn from, and the sentence beneath it names the qualities that make that response good. The explanation helps Claude grasp the reasoning behind good responses as well as their format.